**I've built delegate-heavy iOS apps before. In the Zoom plugin's Video SDK architecture, am I right that SDK events go back to the coordinator, not straight to the views?**

Yes. The video-sdk skill of the Zoom plugin, a partner-built Claude plugin in anthropics/knowledge-work-plugins, recommends an iOS architecture in which the Zoom Video SDK emits SDK delegate callbacks and those callbacks flow into the Session Store / Coordinator. That store is the layer between the SwiftUI or UIKit interface and the SDK. Since the same store is also what calls the SDK, the two form a loop: the store calls the Zoom Video SDK for iOS, the SDK raises delegate callbacks, and the callbacks return to the store.